`ask-analyst` is included in the Diversion plugin for Claude Code, which links Claude Code conversations to commits. It is meant for two kinds of request. One is anything that requires reading the AI conversations captured for Diversion commits. The other is a general question about repository files that benefits from blame plus linked-trajectory analysis.